An insurance firm's claims team already sends its model traffic through Amazon Bedrock, and its internal wrapper is written around the Converse API. A new task has come up: tagging photos of dented bumpers with a short text description. The engineer wonders whether Claude Haiku 4.5 can be reached from that wrapper or whether the code has to be rebuilt.

It can be reached. Besides its other platforms, Claude Haiku 4.5 is offered on Bedrock's `bedrock-runtime` endpoint, the one that serves both the InvokeModel and Converse APIs. The model accepts text and images and returns text, which suits the photo task. Requests on that endpoint name the model with a Bedrock-style ID, here `global.anthropic.claude-haiku-4-5-20251001-v1:0`.

Claude Haiku 4.5 is a legacy model. It remains available, but Anthropic suggests considering a migration to Claude Haiku 5.5.